**Q: I heard the full deployment example in the plugin-dev plugin's command-development skill is one big slash command that does everything. Is that so?**

No, it chains four Claude Code slash commands. The "Complete Deployment Workflow" example in `advanced-workflows.md` (`anthropics/claude-plugins-official`) consists of an initialize command, `/deployment-validate`, `/deployment-execute` and `/deployment-cleanup`. All four share one state file, `.claude/deployment-state.local.md`.

Each of the first three ends by telling the user which command comes next. The initialize command closes with "Next: Run /deployment-validate", the validation command with "Next: Run /deployment-execute", and the execution command with "Cleanup: /deployment-cleanup". According to the document, the workflow "demonstrates state management, sequential execution, error handling, and clean separation of concerns across multiple commands."